**Following the connections in a gateway deployment**

Auth state is kept in PostgreSQL, sign-ins are checked against the company's identity provider (IdP), telemetry flows to the company's OpenTelemetry Protocol (OTLP) collector, and inference goes out to the upstream model provider. On the client side, requests come in over HTTPS with bearer tokens from both Claude Code and Claude Desktop. The component at the center of all these connections, hosted within the organization's own infrastructure, is Claude apps gateway.